**Bypass-permissions mode setting in Claude for Government**

**Bypass-permissions mode** is an Integrations setting on the Claude for Government **Config** page that decides whether members can use the mode that skips permission prompts. That mode is bypass-permissions mode in Claude Code and **Skip all permissions** in Claude for Microsoft 365. The default is **Blocked**. The setting applies to Claude Code where the agency has the **Claude Code** section, to Claude Desktop 1.46388.1 or later, and to Claude for Microsoft 365 where the agency has the **Microsoft 365 features** card.